A sandboxed command on macOS sometimes has to connect straight to a particular `localhost` port, such as 5432, without being able to bind or accept. Anthropic Sandbox Runtime (srt) supports this with a list of port numbers, written like `[5432]`. There is a risk to weigh: the listener on that port is outside the sandbox, so if it is a local proxy it takes traffic past the network allowlist. The setting, available on macOS only, is `network.allowLocalPorts`.